**Q: If my agent overwrites a good memory with nonsense, is the old text gone? I'd like some history of what changed.**

History is built in. In Claude Managed Agents memory stores (public beta), a memory is one text file in a store that persists across sessions, and every mutation to it produces a memory version. A version is an immutable snapshot with an ID beginning `memver_...`. Its `operation` value records the kind of change: `created`, `modified` or `deleted`.

Those snapshots give you an audit trail of how a memory changed, and they support point-in-time rollback, which addresses the bad overwrite you describe. They also support redaction, for cases where a past version contains something that should never have been written, such as an API key.